Who, what, when, where and why should all fit into a press release's lead paragraph of 2-3 sentences. Above the lead sit a factual, newsworthy headline under 80 characters, an optional subheadline and a dateline with city, state and date. Below it come body paragraphs with details and quotes, a standardized company description known as the boilerplate, and the media contact's name, email and phone. This format is the press release template of `content-creation`, a skill in Anthropic's marketing plugin.